**Writing a runbook for an inline-key Kubernetes issuer in Claude WIF. What are the steps for getting the keys, and what ongoing chore should I note?**

For an `inline` federation issuer in Claude API Workload Identity Federation (WIF), fetch the keys from inside the cluster:

```bash
kubectl get --raw /openid/v1/jwks
```

The output is wrapped as `{"keys": [...]}`. Drop that wrapper and put only the contents of the `keys` array into the issuer's `jwks.keys`.

The chore is key rotation. With inline keys, updating the issuer is your job whenever the cluster rotates its service account signing key. That happens rarely, typically only during cluster upgrades, but token exchanges fail with a signature error until you push the new JWKS. A good place for the step is your cluster upgrade checklist.